An indie developer, Ruslan, is building a desktop assistant that talks to an error-tracking service and to the local filesystem. He has been pasting hand-written summaries of each service's abilities into his prompt and wonders how other applications present several backends to one model.

The usual pattern with the Model Context Protocol (MCP) is a unified tool registry. The AI application, called the MCP host, creates one MCP client for each MCP server. It fetches the available tools from all connected servers with `tools/list` and combines them into a single registry that the language model can access.

From that registry the LLM understands which actions it can perform and generates the appropriate tool calls during a conversation. Ruslan can connect to the Sentry MCP server and the local filesystem server, collect both tool lists, and register the merged result.